**Four questions an async tools client answers from memory**

Whenever an event arrives from a Claude Managed Agents session with async tools (the agent continues while its calls wait), the client needs four lookups. Has this event been processed already? The Python reference client checks `seen`. Does the call have a result yet? That is `closed`. Is a custom tool call, one that client code executes, waiting for the server to echo its confirmation? It sits in `asked`. Did this very client allow the call? Its ID is in `approved`. Three are sets of IDs and `asked` is a dictionary. None is written to disk, so a restart erases them, and this code alone isn't restart-safe.